**Recognizing revenue as obligations are delivered**

Delivery or performance determines how much revenue is recognized when Anthropic's finance plugin prepares a revenue entry. The work starts with a review of contracts and performance obligations and includes adjusting deferred revenue balances. Revenue accounts, broken out by stream or category, receive the credit, while the debit falls on deferred revenue or accounts receivable. This treatment belongs to the `revenue` type of the plugin's `journal-entry` skill.